Mei's team reaches Claude Code through Microsoft Foundry. She has just replaced an old key in her shell profile, but she also has a Microsoft Entra access token exported from an earlier experiment. She needs to know which of the two Claude Code will send.

Claude Code has two variables for Microsoft Foundry credentials. `ANTHROPIC_FOUNDRY_API_KEY` holds an API key. `ANTHROPIC_FOUNDRY_AUTH_TOKEN` holds a bearer token, such as a Microsoft Entra access token, which Claude Code sends as the `Authorization: Bearer` header. The token takes precedence over both `ANTHROPIC_FOUNDRY_API_KEY` and the Azure default credential chain, so Mei's leftover token wins. To authenticate with the new key, she removes the token first:

```bash
unset ANTHROPIC_FOUNDRY_AUTH_TOKEN
export ANTHROPIC_FOUNDRY_API_KEY="<api-key>"
claude
```